An integration engineer reading raw results from his company's crypto ledger expects QuickBooks Online to appear under its abbreviation, QBO, and cannot find it.

In the TRES API, as the `tres-invoice-bill-matching` skill of the TRES Finance plugin for Claude Code uses it, the `integratedApp` field identifies each connected app. The skill supports three ERPs (accounting systems), with these values:

- Xero: `XERO`
- QuickBooks Online: `QUICKBOOKS`
- NetSuite: `NETSUITE`

The row he wants is therefore the one marked `QUICKBOOKS`. If a value outside this list appears, the skill says that schema introspection will confirm the enum, the fixed set of allowed values:

```
introspect("IntegrationsQueryNode")
```

This fits the skill's general rule to check the schema rather than guess, since enum values can drift.